Each morning an office administrator at a biotech company wants to see who has asked for a higher Claude spending cap, with the newest asks on top, and then look at one of them closely. The Claude platform's organization API calls these spend limit increase requests and offers two read endpoints for them.

The first lists the requests, most recent first:

```
GET /v1/organizations/spend_limit_increase_requests
```

The second retrieves a single request, identified by the `spend_limit_increase_request_id` in the path:

```
GET /v1/organizations/spend_limit_increase_requests/{spend_limit_increase_request_id}
```

Because the list is already ordered from most recent to oldest, the administrator's morning script does not need to sort it. When a particular request needs attention, she calls the second endpoint with that request's ID.